A later test as a new user requires that your product has no account with the tester's email address and that the browser isn't logged in, yet testing **Continue with Claude** (beta) creates such an account. Deleting that test account from your product, logging out, and removing the connector from Claude are the actions that finish the procedure. They form the cleanup step for testing sign-up from your connector.